**Q: I set `fallbacks` on a Claude Opus 5.6 message thread, yet I got a plain refusal back and no error. Aren't the fallback models always tried?**

Not always on a thread. With message threads (the Messages API beta `message-threads-2026-08-12`, which stores a conversation server-side between requests), a Claude Opus 5.6 or Claude Sonnet 5.6 thread might skip the server-side fallback models. The API raises no error in that case and returns the refusal.

To have the fallback models tried, send the full conversation from your own copy without the `thread` field, keeping `fallbacks` on the request. If the conversation runs through an SDK tool runner that uses a thread, turn the thread off on that runner.